The KMS key produced by the EFS customer-owned storage setup file (Enterprise Frontier Safeguards, in beta, on Amazon S3) is a single-region key with rotation turned on. It lives in the same AWS account and the same region as the bucket. Administration of the key stays with your account. Its key policy mentions neither Anthropic nor the IAM roles that give Anthropic access to the bucket.